On-call staff at a bike-sharing company want failure messages that tell them what to do. Their developer plans two: "the key is dead, replace it" and "the wrong kind of key was configured". The Claude Compliance API reports these cases differently.

When a key of an accepted type, meaning a Compliance Access Key (`sk-ant-api01-...`) or a Console Admin API key (`sk-ant-admin01-...`), fails to authenticate, every endpoint returns 401 Unauthorized. The key is unrecognized, deactivated or expired, and it must be re-enabled or replaced before resending.

A missing key or an unaccepted type, such as a Developer API key (`sk-ant-api03-...`), produces a 404 with the bare message `Not found` instead. One overlap needs care: `GET /v1/compliance/organizations/{organization_id}/settings` and `GET /v1/compliance/organizations/{organization_id}/security_posture` return 401 for those requests as well, so a 401 there can indicate either problem.